A startup has expanded into a new country, and its lone lawyer updates the list of jurisdictions while adjusting her regulatory monitoring. She wonders whether she must repeat the edit in the other legal plugins she uses.

She does not. In Anthropic's claude-for-legal repository, company name, industry, jurisdictions, practice setting and stage are shared across all 12 plugins through one file, `~/.claude/plugins/config/claude-for-legal/company-profile.md`. When she changes one of these through `/regulatory-legal:customize`, the regulatory-legal skill tells Claude to write to that shared file and to note:

> This change affects all 12 plugins — any plugin that reads your jurisdiction footprint now sees [new value].

The notice matters because the edit reaches beyond regulatory work into every plugin that reads the shared profile.